# Design note: keyed maps for server-initiated requests in MCP 2026-07-28

The Model Context Protocol (MCP) 2026-07-28 schema pairs a server's requests for input with the client's answers through map keys. `InputRequests` maps server-assigned identifiers to request objects that the client must fulfill. `InputResponses` uses corresponding keys, and each of its values is the client's result for that request.

Requests of different kinds can sit in one `InputRequests` map. Take a map with two keys, `github_login` and `capital_of_france`, and follow each key from request to response.

The value under `github_login` is an elicitation request in form mode:

```json
{
  "method": "elicitation/create",
  "params": {
    "mode": "form",
    "message": "Please provide your GitHub username",
    "requestedSchema": {
      "type": "object",
      "properties": { "name": { "type": "string" } },
      "required": ["name"]
    }
  }
}
```

In `InputResponses`, `github_login` holds the accepted answer:

```json
{ "action": "accept", "content": { "name": "octocat" } }
```

The value under `capital_of_france` is a sampling request limited to 100 tokens:

```json
{
  "method": "sampling/createMessage",
  "params": {
    "messages": [
      {
        "role": "user",
        "content": { "type": "text", "text": "What is the capital of France?" }
      }
    ],
    "maxTokens": 100
  }
}
```

Its response, again under `capital_of_france`, has a different shape:

```json
{
  "role": "assistant",
  "content": { "type": "text", "text": "The capital of France is Paris." },
  "model": "claude-3-sonnet-20240307",
  "stopReason": "endTurn"
}
```

Both example requests name a `method` and `params`, while neither example response repeats the method. The key is what links each result to its request, and because the server assigns the identifiers, the client reuses them instead of choosing its own.